# Decision Guide: Which Part of the Coding Agent Demo to Check

Anthropic's `riv2025-long-horizon-coding-agent-demo` turns GitHub issues into applications with an agent on AWS Bedrock AgentCore. The repository was made for AWS re:Invent 2025 and is archived, and its issues and pull requests will not be reviewed. Match what you observe to the component responsible.

**If an open issue has not started building,** check its reactions. An issue is a build request, and it qualifies only with a 🚀 reaction from an authorized approver. The cron workflow `issue-poller.yml` is what detects the reaction.

**If you want to know how far an issue has come,** read its labels. The order is open, then `agent-building`, then `agent-complete`, then closed.

**If you need to see what the container was given,** follow the dispatch. The workflow `agent-builder.yml` invokes AgentCore through `invoke_agent.py`, and the JSON payload carries the issue number, title, body and session ID.

**If CloudWatch shows no logs,** inspect the CMD in the `Dockerfile`. After copying the prompts and scaffold template into the workspace, it should run:

```
opentelemetry-instrument python bedrock_entrypoint.py
```

The wrapper at the front is critical, since AWS Distro for OpenTelemetry (ADOT) captures no Python `logging` output when it is missing.

**If your question concerns how a tool call is checked,** go to `src/security.py`. It defines the `PreToolUse` and `PostToolUse` hooks that every Claude SDK tool call goes through. Look at `bash_security_hook` for a bash command and at `universal_path_security_hook` for a file operation. The onboarding guide calls these hooks the single enforcement layer that no other code path can bypass.